Pricing, estimated arrival times and product details are what a rider sees next to the available Uber ride options, which include products such as UberX, UberXL, Comfort and Black. A person deciding between, say, Comfort and Black can view that information within Claude through the Uber plugin, which is listed in the Claude marketplace.